Claude Duet runs on Claude Opus 5.5 during its research preview, and you can't choose a different model. It decides for itself how much effort a job needs. Claude Duet also has its own browser in the cloud, which it uses for websites that have no connector. While the research preview lasts, you can't watch it work in that browser, and you can't take the browser over.